Choosing the place where a Claude model runs inference is done with a control called inference geo. Choosing the place where data sits in storage, at rest, is done with a different control called workspace geo. A developer looking for either one on Claude Platform finds it under a shared heading, since both controls belong to the data residency feature.